Building a financial model with Claude takes two actions from the user. First, the user connects Claude to their data platforms, for example by enabling connectors for S&P Global, Daloopa and Box from the connector library in settings. Second, the user points Claude to the deal under evaluation, being specific about deal parameters, key questions and timeline. Claude then returns working spreadsheets for the financial analysis, which the user can review and edit in Excel with formulas intact.